A billing dashboard for a multi-tenant translation service has one rule: add 10 percent whenever Claude inference is limited to the United States. Tenants reach Claude through different clouds, and the developer wants to know where the rule is valid.

The 1.1x price for US-only inference on Claude 4.6 and later models holds on these platforms:

- **Claude API (first-party), Claude Platform on AWS, and Claude Models on Google Cloud (Anthropic managed):** it applies to requests with `inference_geo: "us"`.
- **Claude in Microsoft Foundry:** it applies to Azure-hosted deployments of the US Data Zone Standard deployment type. The `inference_geo` parameter isn't applicable there.

The rule is wrong for the two partner-operated platforms, Amazon Bedrock and Claude Models on Google Cloud (Google managed), which set their own regional pricing. The dashboard therefore has to tell the two Google Cloud offerings apart.